**The `[…]` paragraph in remote session user messages**

A paragraph that is exactly `[…]` can stand for omitted words in a `user` message when the Compliance API returns a remote session as the messages of the user's chat, as it does for some products. The mark is not dependable: some omissions have none, and a user can type one. Clients of the Retrieve remote session messages endpoint should read the `text` block's `truncated` field instead.